Hugo is working through the Claude Academy course "Claude with Amazon Bedrock" and has just finished the example MCP (Model Context Protocol) client. It runs, but he is staring at the input line wondering how to reach the ready-made templates on the server without memorizing their names.

He types a forward slash. In the course's example client, that lists the server's available prompts as commands. One of them is "/format", which rewrites the contents of a document in Markdown format. When Hugo selects it, the client asks him to choose from the available documents, and the ID of the document he picks is interpolated into the prompt. The client's prompt support rests on two methods: `list_prompts` lists the server's prompts, and `get_prompt` retrieves one with its arguments filled in.